Input for a browser action can carry content relayed from a web page, including characters a person cannot see, and the text an approver reads has to match what will execute. Serializing with `JSON.stringify` is not enough, since non-ASCII characters pass through it unchanged. Replace each one with a visible escape:

```ts
const escape = (ch: string) => `\\u{${ch.codePointAt(0)!.toString(16)}}`;
const shown = (value: unknown) => JSON.stringify(value, null, 2).replace(/[^\n -~]/gu, escape);
```

Apply this to `ctx.input` and `ctx.tabURL`, and display them alongside `ctx.member`. The place for it is the `confirm` callback of `browser_toolset_20260801`, the beta browser toolset in the Anthropic TypeScript SDK.